**Does the overnight prospecting skill at Anthropic's BD team just pull from Salesforce?**

Salesforce is only one of its inputs. For the overnight prospecting skill, a scheduled task that researches each account in a rep's book, Claude also connects to sales tools like Apollo and Common Room, to Gong, and to Anthropic's data warehouse. John Albert, the Anthropic business development rep who described the setup in August 2026, says Claude performs deep research across these systems and then validates it against two things his team has curated: outbound guidance and ideal customer profile (ICP) criteria. Albert says these pieces add context that helps Claude work more like a business development rep at Anthropic.